**How do I pull one month of Claude spend per cost code programmatically, ideally without a call for each day?**

Use the cost report in the Analytics API, which is in beta for Claude Enterprise, so paths and names may change. Turn on the Analytics API, then have your Primary Owner create a key with the `read:analytics` scope. Request daily buckets with `time_bucket_width=1d`; they cover up to 31 days per call, which is enough for a full month. This request groups by a project tag named `cost_code`:

```
GET /v1/organizations/analytics/cost?starting_at=...&ending_at=...&time_bucket_width=1d&group_by[]=tags.claude_project[cost_code]&limit=1000
anthropic-version: 2026-10-21
anthropic-beta: analytics-usage-cost-2026-08-24
```

Fill in `starting_at` and `ending_at` with your range. Each call returns up to 1000 rows, so keep paging while `has_more` is true.